# Two branches that never run

Coverage data from a garden center chain's upload screener shows two dead branches: one for files above the size limit and one for files that Anthropic couldn't read. Staff have certainly tried oversized planting guides.

The screener is an AI security server for Inference hooks (Claude Enterprise only; file checks are in beta), and not every upload produces a file frame for it. Anthropic can refuse a file without sending a frame, for example one over the organization's size limit. It can also let a file proceed with no frame, for example one that no file check covers. If Anthropic has to send content and can't read the file, it sends no frame, and the **Failure handling** setting decides that file.

Server code can't act on uploads it never sees, so the team should review the size limit, file check coverage and **Failure handling** instead.